Whenever a developer at a property-management startup updated her maintenance-request agent, all new tenant conversations got the change at once. She wants most tenants to stay on the proven setup while one building tries the new one.

In Claude Managed Agents (beta), agents are versioned, and a session is an agent instance within an environment. Passing the agent ID as a string selects the latest version, which explains what she saw. Passing an object instead pins the session to a specific version. In Python:

```python
pinned_session = client.beta.sessions.create(
    agent={"type": "agent", "id": agent.id, "version": 1},
    environment_id=environment.id,
)
```

The object has `type` set to `"agent"`, the agent's `id`, and a `version`. Pinning controls exactly which version runs and lets her stage rollouts independently: most buildings keep version 1, and the trial building's sessions name the newer version.